Before installing anything for his team, Darnell, an operations lead at a small agency, wants to know who is behind it. A colleague has asked to use a tool for checking the overlays and sign-up forms on client sites, and Darnell's question is whether anyone has confirmed the maker's identity.

The Claude marketplace listing for Pop Ups & Forms - Poptin answers that. Its developer tier is Verified, and Verified plugins come from developers whose identity Anthropic has verified. The listing names Poptin as the maker. The tier is a statement about the developer's identity, which is the point Darnell wanted settled. The plugin appears under two categories, Marketing and Websites, which fit its job of analyzing and managing existing Poptin popups and forms.